**I can't find an "operator-only authentication" toggle to switch off. Where is it?**

*I've been hunting for something labeled "enable" that I can uncheck.*

The control is worded the other way around: you turn a "disable" setting on. For a Linked billing app (Claude Platform OAuth, in beta), open the app's **Client authentication** tab in the Claude Console. Under the operator service account, turn on **Disable operator-only tokenless authentication**, then confirm in the dialog box. The API calls this setting `disable_operator_only_auth`.

While it is on, only a customer's own access token can bill them. Turning the same setting off restores the default, operator-only authentication, in which the service account can bill any linked customer without that customer's token.